**Q: What does Gradial actually do? I saw the name among Claude customers.**

Gradial is an AI-native platform, made by a North American software startup, that executes the operational work between a marketing brief and a live campaign for enterprise teams. Its AI agents handle workflow execution, which includes content authoring, asset tagging, governance, QA and AI search optimization. Anthropic's case study of the company, titled "Gradial scales enterprise marketing execution with Claude Opus 4.7," describes how Claude runs inside the platform to carry out parts of that work, such as authoring content within enterprise design systems, brand rules and CMS (content management system) architectures.